An operations analyst named Tomás wants Claude to click through a desktop app and read spreadsheets in a project folder. In Claude Duet for Mac, neither works for him or for his teammates, and reinstalling changes nothing.

His admin should check how the organization is configured. Two features are involved: computer use (beta, off by default), which lets Claude see, click, and type in allowed apps, and folders, which let Claude search and read files in added folders. Neither is available to organizations with any of these:

- the HIPAA-ready configuration
- zero data retention (ZDR) for Claude Code
- customer-managed encryption keys (CMEK)
- a custom data retention period
- FERPA or K-12 settings

One match is enough. Tomás can still share a file by attaching it, dropping it in, or opening it with the app. On Enterprise plans, Claude Duet for Mac is in private beta.